A florist has closed her books and wonders which numbers she needs before anyone can explain the month to her in ordinary language. The worked P&L (profit-and-loss) example in the month-end-prep skill of Anthropic's Small Business plugin shows a short set of inputs: key figures compared with the prior month, plus a few drivers.

For its sample candle business in March 2024, the figures are:

- Revenue: USD 18,400 (Feb: USD 15,200), +21% month over month
- COGS (cost of goods sold): USD 7,360 (Feb: USD 5,776), giving a gross margin of 60% (Feb: 62%)
- Net income: USD 4,150 (Feb: USD 3,100), +34% month over month

The drivers are a spring collection launched March 8, beeswax costs up about 8% from a new supplier, and higher Shopify fees due to volume. The example turns these into a plain-language narrative addressed to the owner as "you."